Print on Demand Listings for Etsy is a plugin offered in the Claude marketplace on claude.com. Its job is writing the text of an Etsy listing for print on demand (POD) goods, such as T-shirts, mugs and posters. For a product, Claude produces three things with this plugin: an Etsy title, a set of 13 tags and a description.